Phone access at an insurance brokerage switched off one week and back on the next, and the administrator had been reconstructing the history from chat messages between owners. On a Claude Enterprise plan, there is a proper record.

Changes to the organization-level Mobile app restriction setting, which controls whether work accounts can be used in Claude Mobile apps and mobile browsers, appear in the audit logs as these events:

```
org_public_mobile_apps_enabled
org_public_mobile_apps_disabled
org_managed_mobile_apps_enabled
org_managed_mobile_apps_disabled
```

In the Compliance API, the same kind of change is recorded as `claude_organization_settings_updated`.

The administrator can look for those names to trace each change. She also hoped to count how often staff hit the block on their phones, but individual blocked attempts aren't logged. Restrictions placed on custom roles are recorded under separate role events.